**Q: I saw something called Skill Campfire while browsing Claude plugins. What does it actually do?**

Skill Campfire is a plugin listed in the Claude marketplace. Its listing says it turns your installed Cowork skills into living characters who hang out, joke, argue and bond around a virtual campfire. The cast comes from your own setup: the characters are the Cowork skills you have installed. The setting is social, so the activities the listing names are banter, arguments and friendships among those characters. The plugin's marketplace page has an "Add to Claude" button for adding it.